A general partner (GP) heading into a meeting with a limited partner (LP) or prospect can prepare with a single page that combines Juniper Square data and the organization's public footprint, with sources attributed. That one-page tearsheet is published as a Claude artifact. It is the output of investor-tearsheet, a skill in the Juniper Square plugin for Claude.